`Authorization: Bearer` is the header in which the API key travels for Anthropic SDK and `ant` CLI releases that send API version `2026-10-21` by default. Microsoft Foundry clients are the exception and don't send the key this way. A proxy or gateway in front of the Claude API that reads only `X-Api-Key` causes a 401 `authentication_error` with these releases. The fix is to change the gateway to read `Authorization`.